**Can I read or set Claude API rate limits from code?**

*We provision workspaces with scripts, and clicking through the Console for each one is tedious. Is there a programmatic option?*

Yes, the Rate Limits API is meant for this. On the read side, it returns the current rate limits for your organization and for your workspaces. On the write side, it lets you set workspace rate limits.

Setting applies to workspace rate limits, and those can't lift your organization above its own limits. To raise the organization's limits, use **Request tier increase** on the Claude Console's Rate limits page or contact Anthropic support. Also keep in mind that per-workspace rate limit configuration is not available on Claude Platform on AWS.